"Connector never appears" is the entry in the QuickDesign skill's MCP troubleshooting table for users who cannot get the QuickDesign connector to show up in claude.ai. The likely cause it gives is that claude.ai's custom-connector feature is plan-gated, limited to the Pro, Max and Team plans. Users on the free tier are directed to QuickDesign's CLI path, the `quickdesign` binary running on their own machine.